Before emailing two hundred music teachers to reconnect their accounts, the developer of a lesson-notes app should ask whether reconnecting can help at all. The trigger was a wave of 403 `user_profile_not_billable` errors from Claude Platform OAuth linked billing (beta), which charges each teacher's Claude organization.

Linking the same organization again can fix just one cause: operator-only authentication is turned off, so only a customer's own access token can bill them. Even then, first send the token that you hold, refreshing it if it has expired. Relink when you hold no refresh token or the refresh returns `invalid_grant`.

The other causes survive a relink. A request with the wrong credential has to be corrected in the app. An organization that isn't eligible or has no billing set up stays that way after approving again. A cause that only Anthropic can see needs a refused request's ID sent to Anthropic support.